**Taking a user out of an RBAC Group through the Claude API**

An administrator of a Claude Enterprise organization who wants to end a User's membership in an RBAC Group sends an HTTP `DELETE` request to that membership's path:

```
DELETE /v1/organizations/rbac_groups/{rbac_group_id}/members/{user_id}
```

This beta operation is called Remove RBAC Group Member. One exception applies: when an identity provider provisioned the group, so that its source type is `"scim"`, membership cannot be changed via the API. Organizations other than Claude Enterprise organizations have no access to the RBAC Groups API.